**Q: I've always called `logging/setLevel` at the start of an MCP session. Does that carry over to the 2026-07-28 revision?**

It doesn't. In modern MCP (the 2026-07-28 revision), `logging/setLevel` is gone and logging is no longer session-scoped. The client opts in per request by stamping `_meta["io.modelcontextprotocol/logLevel"]` on each outgoing request:

```json
"_meta": { "io.modelcontextprotocol/logLevel": "debug" }
```

Server authors have a matching rule: a server MUST NOT emit `notifications/message` for a request that did not opt in. Logs emitted while handling a request travel on that request's SSE response stream. The single `logging/setLevel` call you're used to applies only to legacy MCP, before that revision.